**Q: First time doing this. Our applications are reconnected after a self-hosted Claude Managed Agents database restore. What loose ends are left?**

Three cleanup tasks belong at this stage. If you paused any scheduled deployments, ask their creators to unpause the ones that they still want.

If you use the Files API, get a list of the files whose contents are gone:

```
cma-server files audit
```

The documentation in the new release archive shows how to run it.

Finally, look at the database whose name ends in `_upgraded`. It still holds what clients wrote after the backup, so keep it while you need that data and drop it afterwards. Putting the workspace retention value back from `0` is a separate job for later.